**When `app.registerTool` fits**

`app.registerTool` is the MCP Apps SDK option for developers who want to describe each tool's input with a schema library, such as zod 4.2 or later, and avoid writing JSON Schema themselves. It runs in the script of a view, one rendered instance of the MCP App's UI in Claude, and registers an app tool that Claude can call to change the screen. Each call registers a single tool, so a view with three app tools calls `app.registerTool` three times. It requires `@modelcontextprotocol/ext-apps` 1.7.0 or later.